Faster synthesis of qualitative findings, with deeper insight, is the benefit claimed by one entry in the Claude marketplace. That entry describes an AI-powered research assistant and invites users to make a research product a native part of their research workflow. The product is Listen Labs, and the claim comes from the marketplace page for the Listen Labs plugin for Claude.